**Q: What extra features do I gain by upgrading the text editor tool from the January 2025 type to the July 2025 one?**

Features aren't the way to choose here. Some Anthropic tools on the Claude API, like web search, have versions that you select by capability, but the text editor tool is model-keyed: the model you target determines the `type`.

- Claude 4 and later models: `text_editor_20250728`
- Earlier models: `text_editor_20250124`

Switch to the July type when you move to Claude 4 or later, and stay on the January type while you target an earlier model. Neither version needs a beta header, and in both the text editor is a client tool, so Anthropic defines the schema and your application carries out the calls.